An organization that runs several projects on the Claude API may want to track each project's usage separately, keep related API keys together, apply its own spend or rate limits, and control access through user roles. The Developer Console feature that covers all four needs is called Workspaces. Anthropic introduced it on September 10, 2024.